**I assumed a self-hosted worker for Claude Managed Agents has to be a process that runs around the clock. Is that the only pattern?**

An always-on worker is one option, and the other is to trigger workers from webhooks. Self-hosted sandboxes in Claude Managed Agents (beta) allow either deployment pattern.

In both cases the job is the same. The environment worker is a process on your infrastructure that serves the work queue of a `self_hosted` environment. When you create a session targeting that environment, Anthropic enqueues it as a work item. A worker claims the item, runs the agent's tool calls locally, and posts back the results. If no worker is connected, the session stays queued rather than failing.